Diego, a sales operations lead, has explained his Monday pipeline review to Claude four weeks running. He would like to save the process for good, but he has been staring at an empty document, unsure how to structure it by hand.

What he wants is a Claude Cowork skill, a reusable folder of files that teaches Claude to do a specific kind of work his way, and the fastest route to building one is to do it with Claude. He starts a new conversation, selects Cowork if he sees the option, and says something along these lines:

```
I want to build a skill for my Monday pipeline review. Walk me through what you need to know.
```

Any recurring process can take the place of the pipeline review in that sentence. Claude then responds with a few questions about the work.